**"Safety Case and Transcript storage" on the EFS card: fill it in or leave it empty?**

That depends on your platform. The setting appears when you configure Enterprise Frontier Safeguards (EFS, in beta) on a workspace's Data retention page in the Claude Console, alongside **Sealed Safety Data storage**.

On Claude Platform on AWS, select your bucket under **Safety Case and Transcript storage** as well as under **Sealed Safety Data storage**.

On Claude Platform, the setting is optional, but leaving it empty has a consequence: your team receives Safety Cases only if your organization has access to the Safety Cases API. You can choose your bucket there provided it's able to receive Transcripts and Safety Cases.